To find contracts whose cancel-by deadline went by with no cancellation on record, a user of the commercial-legal plugin in Anthropic's claude-for-legal repository adds the `--missed` flag to the renewal-tracker command. The skill calls this view Mode 4.

```
/commercial-legal:renewal-tracker --missed
```

Looking further ahead than the default window takes a different argument, `--days N`, where N is the number of days. A 180-day view is requested like this:

```
/commercial-legal:renewal-tracker --days 180
```